**Setup token on a new install of a Claude Enterprise MCP tunnel: does it reuse the existing CA?**

It adds another one. Every install of the tunnel stack that is set up with a setup token adds a certificate authority (CA) to the tunnel, and that CA counts toward the tunnel's maximum of two. If your first cluster already used a setup token, a second cluster set up the same way brings the tunnel to its limit.

To keep room for a CA replacement, share your own CA between clusters instead. Docker Compose has a separate arrangement: an added host uses the first host's server certificate and CA, and you don't run setup or schedule renewal on that added host.